Win/Loss Themes is a section of the competitive battlecard, the one-page reference for sales and marketing teams described in the competitive-brief skill of Anthropic's marketing plugin. It records three things about a given competitor: common reasons deals are won against it, common reasons deals are lost to it, and what types of prospects favor that competitor versus you.